**Q: Python snippet for fetching the latest ZDR eligibility list from the Claude API?**

It takes two calls: look up the newest version of the zero data retention (ZDR) eligibility list for the `efs_edc_20261119` policy, then download that version by its ID. Both calls require the `platform-efs-attestation-2026-11-05` beta, and the SDK and the CLI send it for you.

```python
import anthropic

client = anthropic.Anthropic()

page = client.beta.user_profiles.eligibility_lists.list(
    policy="efs_edc_20261119",
    limit=1,
)

for version in page.data:
    file = client.beta.user_profiles.eligibility_lists.download(version.id)
    file.write_to_file("eligibility_list.csv")
```

With `limit=1`, the response holds the newest version. These requests work only on the Claude API, and your company receives the list only after accepting the Platform Zero Data Retention terms.